**`multiSelect: true` on `AskUserQuestion`**

`multiSelect: true` is a per-question setting supported by the Claude Agent SDK's `AskUserQuestion` tool, for questions where more than one option can be chosen. The TypeScript AskUserQuestion HTML previews demo does not handle it as written, because it sends back only one label per pick. Supporting it takes three changes: make `pick()` accumulate labels, add a "Done" button, and join the labels with `", "` in the answer value. With `labels` as the accumulated array, the join is:

```ts
labels.join(", ")
```